`ScopeID = session.ID` limits a `client.Beta.Files.List` call in the C# SDK to the files of a single Claude Managed Agents session (beta). Those files include whatever the agent wrote to `/mnt/session/outputs/`. The property has a companion requirement: the same request must set `Betas` to `managed-agents-2026-04-01`, since `ScopeID` depends on that value.

```csharp
var files = await client.Beta.Files.List(new()
{
    ScopeID = session.ID,
    Betas = ["managed-agents-2026-04-01"],
});
```

Here `session` is the object returned by `client.Beta.Sessions.Create`.